A musician has one abstract artwork from Claude and asks for five more pages to go with it. He hopes they will feel connected without being recolored copies.

Anthropic's canvas-design skill (`skills/canvas-design/SKILL.md` in the anthropics/skills repository) gives Claude a frame for this case, which applies when extra pages are requested. Claude is to treat the first page "as just a single page in a whole coffee table book waiting to be filled." The original is therefore one piece of a larger set.

Each following page should be a unique twist on the original and a memory of it. Taken together, the pages should "almost tell a story in a very tasteful way." The skill closes this guidance by telling Claude to exercise full creative freedom in making them.